**Questions and answers: Claude Code routines as described for a Code with Claude session**

*Which command creates a first routine?*

The description of the Code with Claude session on building a proactive agent workflow with Claude Code points to the /schedule command. It said that people who attended would come away one /schedule command short of having a routine of their own.

*What is a routine supposed to do?*

According to the same description, routines make Claude Code act as "a proactive teammate." The behavior it gave for that phrase was specific: Claude Code reads the developer's repository and opens a pull request, meaning a proposed code change put up for review, and it does so before the developer has opened their laptop.

*Which decisions go into a routine?*

Three were named: trigger, context and steering. The session description framed these as the decisions "behind any routine," so they were offered as general to routines and were not tied only to the example shown in the session.

*How many routines was the session going to build?*

The billing promised one, built end to end for the audience to see. That demonstration was paired with the teaching on trigger, context and steering decisions.

*Is there a recording?*

The session's page on claude.com carries a link labeled "Watch recording."